**Choosing what a new project's threads can read**

When creating a Claude Code project, you can point its threads (worker sessions) at GitHub repositories and at reading material in the form of files, folders, and Google Drive folders. Keep the repository list to the ones the majority of tasks rely on, since **Project settings > Environment** lets you extend it afterward. These items go in the **New project** dialog's **Context** field, one click of **+** per item, and the field can be left empty. Projects are in public beta on Pro, Max, Ultra, Team, and Enterprise plans.